Priya, a QA tester for a recruiting app, sees the Android release build crash at runtime. A colleague recently switched on extra build tooling to cut the app's size after Zoom interviews were added, and he insists he used Zoom's own rules.

If the tooling is ProGuard or R8, the crashes match a known warning. The SDK Size Optimization guide in the Zoom plugin (Anthropic's `knowledge-work-plugins` GitHub repository) says ProGuard/R8 is not fully supported with the Zoom SDK. It warns that ProGuard/R8 causes crashes even with Zoom's provided rules, that users report runtime crashes, and that developers use it at their own risk.

The guide's primary Zoom-recommended way to reduce Android package size is ABI filtering, which keeps only the needed CPU architectures, for example with `abiFilters 'arm64-v8a'` in the app module's `build.gradle`.